**Confirming a work item through `claude.googleapis.com`**

An access token printed by `gcloud auth application-default print-access-token` authenticates the POST below. Its path names a project, the `global` location and a workspace, then continues after `invoke` with the environment work route.

```bash
curl https://claude.googleapis.com/v1/projects/$ANTHROPIC_GOOGLE_CLOUD_PROJECT/locations/global/workspaces/$ANTHROPIC_GOOGLE_CLOUD_WORKSPACE_ID/invoke/v1/environments/$ENVIRONMENT_ID/work/$WORK_ID/ack \
    -X POST \
    -H "Authorization: Bearer $(gcloud auth application-default print-access-token)" \
    -H 'anthropic-beta: managed-agents-2026-04-01' \
    -H 'anthropic-version: 2026-10-21' \
    -H 'Content-Length: 0'
```

Sending it shifts a self-hosted work item from `queued` to `starting`. This is how the beta Acknowledge Work endpoint is called on Google Cloud (Anthropic managed), a step that the environment worker in the SDKs and CLI handles automatically.